Per-user values in a Claude API prompt prefix stop different users from sharing a prompt cache entry. A Python f-string that puts a session or user ID in the system prompt gives each user a prefix of their own. A tool set that varies by user is just as limiting: tools render at position 0, so nothing caches across users.

```python
system = f"User ID: {user_id}\n{instructions}"  # per-user prefix
tools = build_tools(user)                       # varies at position 0
```